"What should the very first run do?" asks a developer about to hand an agent a ticket-resale marketplace that will take many sittings to build. Her instinct is to let it start on the login screen immediately.

With the memory tool on Claude Platform, Claude keeps files under `/memories` that last across sessions, stored by her application. The multisession software development pattern for this tool begins with an initializer session, which sets up the memory files before any substantive work starts. It prepares three things:

- A progress log, tracking what has been done and what comes next.
- A feature checklist, defining the scope of work, such as listings, search and checkout for this marketplace.
- A reference to any startup or initialization script that the project needs.

The login screen waits until these files exist for later sessions to read.